**Q: Skill entry has `resources` set to `"dynamic"`. Does a saved approval still apply?**

Not to whatever the server is serving now. SEP-2640, the MCP Skills Extension (created 2026-04-23, Final), normally binds a persisted approval to the skill entry's `resources` set, the list of every file `uri` and `digest` observed when the user approved. When `resources` is the value `"dynamic"`, the skill cannot be content-bound in that way. Hosts MAY simply decline to load such a skill. If a host does load it, it MUST NOT treat a stored approval as covering the content the server currently serves.